To restructure code with a review step up front, a developer can put that step into the request itself. Telling Claude Code "refactor [module] to [goal] — use plan mode so I can review first" names the target module, states the goal and asks for plan mode, which lets the developer look things over first. This wording is the safe refactor template from Anthropic's Claude Code communications kit.